A game studio has an agent write quest dialogue against a demanding list of criteria. The designer wants to allow more rounds of work on hard quests and pencils in 50 for the settings screen. Until now the studio never set a number at all.

The setting is `max_iterations` on the `user.define_outcome` event of Claude Managed Agents (beta, header `managed-agents-2026-04-01`), the event that gives a session a goal and a rubric. When the field is left out, it defaults to 3, so that is what the studio has been getting. The maximum is 20, which puts 50 out of range.

```json
{
  "type": "user.define_outcome",
  "description": "Write dialogue for the lighthouse quest",
  "rubric": { "type": "file", "file_id": "file_01..." },
  "max_iterations": 20
}
```

The settings screen should stop at 20 and can show 3 as the default.